**We've got years invested in our build pipelines and version control. If we brought in Claude Code for a modernization project, would we have to replace all that?**

Not according to Anthropic. Under the heading "Made for enterprise" on its code modernization page, Anthropic says Claude Code integrates with what a team already has, and it names three things: existing CI/CD (continuous integration and continuous delivery) pipelines, version control systems and development workflows. Anthropic adds that this integration happens while ensuring enterprise-grade security and compliance. The stated approach is to fit Claude Code into current tooling for the modernization work.